**I made a status page with project-artifact last week and things have moved since. Do I need to hand over all my sources again and send everyone a new link?**

Neither step is needed. In any later session, say "refresh the artifact". Anthropic's project-artifact plugin remembers both the project's sources and the URL it published to. It gathers the live state again, redeploys the status page to the same URL, and answers with a short summary of what changed. The link you already passed around keeps pointing at the current page.